An analyst at an investment firm needs three quick data points on the scale and standing of WRTN, a company that offers AI services to consumers in South Korea and Japan. Anthropic's customer case study on WRTN supplies them as the results of the company's work with Claude.

First, WRTN served 4.5 million monthly active users. Second, it provided AI interactions in traditional Korean across entertainment, companionship and productivity use cases. Third, it was rapidly closing the gap with larger competitors in the Asian market. In his memo, the analyst attributes all three points to Anthropic's case study and records them as describing WRTN at the time it was written.